**Q: Is there a second place to find a flagged message's text, other than the Safety Cases API?**

There can be, depending on the workspace. When requests to read the flagged message keep failing, check first whether the workspace has a Case bucket. If it does, look in that bucket for the message's Transcript. You don't have to search for it by hand: open the Safety Case file and read `transcripts[].object_key`, which gives the Transcript's location.

Your own logs are the next fallback, for when no Transcript exists. With either one, you still need to respond to the Safety Case within its 7 days.